**Q: I've been looking at how the Lattice plugin for Claude handles reviews. I believe saving a draft, validating it and submitting are separate tools. Correct?**

That is correct, going by the tool names on the Lattice plugin's Claude marketplace listing: `save-draft-review`, `validate-draft-review` and `submit-review` are three distinct entries. They belong to a group of eight review tools. The other five are `get-draft-reviews`, `find-reviews`, `get-review-cycles`, `get-review-context-for-reviewee` and `get-review-packet-for-reviewee`. Note the last pair, which differ only in the words "context" and "packet." The listing supplies the names without descriptions, and it does not prescribe an order in which to use them. Reviews are the largest group among the plugin's 20 tools.